A paralegal researching New Jersey Medicaid rules has downloaded some billing documents from the state's claims site and asks whether these are the actual provider manuals. The state Medicaid policy checklist in the fraud-detection skill of Anthropic's anthropics/healthcare repository draws the distinction.

The NJMMIS site offers Billing Supplements. They sit behind an ASP.NET dropdown postback, a menu that submits the page to load a choice, covering 28 provider types. The PDFs themselves are at addresses of the form `?document=<file>.pdf`, and curl, the command-line download tool, can fetch them. The checklist says the state's true manuals are elsewhere: N.J.A.C. 10:49+ on LexisNexis, available in HTML only. The paralegal needs that second location for the manuals.